Sanity is a plugin listed in the Claude plugin marketplace on claude.com. Its listing describes it as an integration with the Sanity content platform. Three kinds of components come bundled in the plugin: an MCP server, agent skills and slash commands. The plugin carries the same name as the content platform that it integrates with.